A warehouse shift lead wants a short animated picture of a forklift doing a victory lap, to post in the team's Slack when a truck is loaded early. He has no animation experience and wonders whether Claude has anything built for this.

Anthropic's anthropics/skills repository on GitHub includes a skill called slack-gif-creator, defined in `skills/slack-gif-creator/SKILL.md`. A skill is a folder of instructions, scripts and resources that Claude loads dynamically for a specialized task. This one supplies knowledge and utilities for creating animated GIFs optimized for Slack, in three kinds: constraints, validation tools and animation concepts.

The skill's description says when it applies: when users request animated GIFs for Slack, with the example "make me a GIF of X doing Y for Slack." The shift lead's request, a GIF of a forklift doing a victory lap for Slack, fits that pattern.